`GET /v1/sessions/{id}/events`, the paginated event list in Claude Managed Agents, is supposed to return immediately. If it ever hangs after the response headers, you have likely called the long-lived `GET /v1/sessions/{id}/events/stream` by mistake, or hit a server-side stall. Report the hang, and do not treat it as a problem with client configuration.